An agent that clicks through a web application's screens to test its login flows worked well on Claude Mythos 5.1. After its developer switched to `claude-mythos-5-2` on the Claude API, each request that declared the screen-control tool failed with a 400 error.

The cause is the tool version. Claude Mythos 5.2 rejects a `tools` entry of type `computer_20251124`, the earlier computer use tool, on every platform except Amazon Bedrock. On Amazon Bedrock the earlier tool still works.

Claude Mythos 5.2 supports computer use through the `computer_toolset_20260801` toolset. The developer declares `computer_toolset_20260801` in place of `computer_20251124`. Swapping the name is only part of the fix: the agent loop, meaning the code that carries out the model's tool calls and returns results, also has to be updated for the toolset.